Cache hits drop every time a film festival's scheduling bot announces a venue change. The bot runs on Claude Models on Google Cloud (Google managed), and its developer handles each change by editing the top-level `system` field. That edit alters the very beginning of the prompt and invalidates the cache for everything after it.

The fix is a mid-conversation system message. The developer leaves `system` alone and appends a `{"role": "system"}` message to `messages`, after the latest `user` turn. The cached prefix stays the same.

On this platform the Messages API supports the feature on thirteen models:

- three Fable models: Claude Fable 5.2, 5.1, 5
- three Mythos models: Claude Mythos 5.2, 5.1, 5
- four Opus models: Claude Opus 5.6, 5.5, 5, 4.8
- two Sonnet models: Claude Sonnet 5.6, 5.5
- Claude Haiku 5.5